**Looking through Claude Code's API request events, I see extra requests tagged `agent_summary`. What are they, and will my subagents break if I stop them?**

Requests with `query_source` set to `agent_summary` write the progress summaries for subagents, such as "Running auth module tests". To stop them, set `CLAUDE_CODE_DISABLE_AGENT_PROGRESS_SUMMARIES` to `1` on Claude Code v2.1.318 or later. Subagents keep working without the summaries.

```bash
export CLAUDE_CODE_DISABLE_AGENT_PROGRESS_SUMMARIES="1"
```

Take care if you build on the Agent SDK, because the variable overrides `agentProgressSummaries`. An app that passes `true` for that option still gets subagents' `task_progress` events, but they arrive without the `summary` field.